**Q: My stress-test report from the Claude Code Migration Kit blames the rulebook for every single difference between the two translations. That strikes me as fishy. Is it?**

Your suspicion matches the prompt's own view. `prompts/03-stress-test.md` compares a rulebook-following translation with a native one written without the rules, and it treats the rulebook as the defendant, not the judge. That stance doesn't make the native version automatically correct, and "native is wrong" has to remain a verdict that can be given. When the rulebook wins a difference, that difference indicts nothing. The prompt says that a report where every difference indicts a rule is as suspicious as one where none does.